Students drop in on Dr. Okafor at irregular hours, so he wants a standing Zoom room with no date attached, one that they can enter before he arrives. His department's developer is writing the request.

The meeting lifecycle example in the Zoom plugin (partner-built/zoom-plugin in Anthropic's knowledge-work-plugins repository) calls this a PMI meeting, meaning a personal room. According to that example, it uses `type: 3`, which is recurring with no fixed time, together with the setting `use_pmi: true`. The sample also turns on `join_before_host: true`, and it contains neither a `start_time` nor a `duration`.

```javascript
const pmiMeeting = {
  topic: 'My Personal Room',
  type: 3,  // Recurring with no fixed time (PMI)
  settings: {
    use_pmi: true,
    join_before_host: true
  }
};

const meeting = await createMeeting(accessToken, pmiMeeting);
```

`createMeeting` is the example's helper that posts the object to the Zoom REST API's meetings endpoint.